# Tracing One Repository Question Through the Observability Agent

Anthropic's `claude-cookbooks` repository documents, for the Observability Agent built on the Claude Agent SDK, the order of messages that follows a user's question about a repository. Four participants take part: the user, the agent, the GitHub MCP server (the intermediary that retrieves GitHub data for the agent) and the GitHub API. The exchange has seven messages, listed here with their exact labels.

1. **User to agent, "Query about repo".** The user asks something about a repository.
2. **Agent to GitHub MCP, "Connect via Docker".** Docker is the means by which the agent reaches the server.
3. **Agent to GitHub MCP, "Request data".** With the connection made, the agent asks for what it needs.
4. **GitHub MCP to GitHub API, "Fetch info".** The call to GitHub comes from the MCP server.
5. **GitHub API to GitHub MCP, "Return data".** The API's reply goes back to the server that asked.
6. **GitHub MCP to agent, "Process results".** The results travel on to the agent.
7. **Agent to user, "Display answer".** The user sees the response.

Steps 4 and 5 are the only ones that involve the GitHub API, and the agent is party to neither. The MCP server is both the sender of the fetch and the receiver of the returned data.

Docker is not one of the four participants in this sequence; it appears only in the label of step 2. The companion architecture diagram does give it a node of its own: there the GitHub MCP Server points to a Docker container, which in turn points to the GitHub API.